# Code review: "find the keys that act as this service account"

The change under review calls the Claude API's List API Keys endpoint, `GET /v1/organizations/api_keys`. Its goal is to list the keys that act as one service account, whose ID is in the shell variable `SERVICE_ACCOUNT_ID`.

```bash
curl -G https://api.anthropic.com/v1/organizations/api_keys \
    -d "created_by_user_id=$SERVICE_ACCOUNT_ID" \
    -H 'anthropic-version: 2026-10-21' \
    -H "Authorization: Bearer $ANTHROPIC_API_KEY"
```

**Comment 1: wrong filter.** `created_by_user_id` filters by the ID of the User who created the key. The goal concerns the identity that a key acts as, and the parameter for that is `principal_ids[]`, an optional array of strings that takes IDs of users or service accounts. Suggested replacement:

```bash
curl -G https://api.anthropic.com/v1/organizations/api_keys \
    -d "principal_ids[]=$SERVICE_ACCOUNT_ID" \
    -H 'anthropic-version: 2026-10-21' \
    -H "Authorization: Bearer $ANTHROPIC_API_KEY"
```

**Comment 2: guard against an unset variable.** An empty `principal_ids[]` value has a meaning of its own: it matches the API keys that act as neither a user nor a service account. If `SERVICE_ACCOUNT_ID` is unset, the corrected script sends that empty value and asks a different question. Please stop the script when the variable is blank.

**Comment 3: creator and principal are separate fields.** Anthropic's example response shows a key with `key_type` `"user"` that has a `created_by` object and also these two objects:

```json
{
  "principal": {
    "type": "user_actor",
    "user_id": "user_01WxYzAbCdEfGhJkMnPqRsTu"
  },
  "scope": {
    "type": "workspace",
    "workspace_id": "wrkspc_01AbCdEfGhJkLmNpQrStUvWx"
  }
}
```

The same user ID appears in `created_by` and `principal` in that example, which can hide the difference between the two filters.